**Q: On Claude Haiku 4.5 I got thinking summaries without setting anything display-related. That carries over to Claude Sonnet 5.6, doesn't it?**

It doesn't. The thinking configuration's `display` setting decides what text comes back, and `"summarized"` is the default on Claude Sonnet 4.6, Sonnet 4.5, Sonnet 4 and Haiku 4.5. Claude Sonnet 5.6 instead returns `thinking` blocks with a signature and no text by default.

When you migrate Messages API code from any of those four models, set `display` to `"summarized"` explicitly to keep receiving thinking text. The field is `display_` in the Ruby SDK and `Display` in the C# and Go SDKs. With that value, Claude Sonnet 5.6 returns summaries of its reasoning along with the progress updates that it writes between tool calls.